Routes and check-ins in a field sales workflow are covered by seven tools in one Claude marketplace listing. Check-ins have `create_checkin`, `get_checkins` and `update_checkin`, while routes have `create_route`, `get_route`, `list_routes` and `update_route`. Together they make up a third of the 21 tools named for Badger Maps (Standard), the claude.com entry for the Badger Maps field sales platform.